**Dynamic workflows in Claude Managed Agents**

Dynamic workflows let a Claude Managed Agents agent write a workflow for a job that has many pieces. A workflow is a program that runs many agents in phases and combines their results. After the agent writes it, the server executes it in the background, and that execution is called a workflow run. Reviewing hundreds of documents is a typical case. The feature arrived on October 9, 2026, in beta, with the `managed-agents-2026-04-01` beta header.